To start a coding session with no terminal open, a developer can link GitHub repositories in the browser, write a description of the work, and leave the implementation to Claude. The address that Anthropic gave on October 20, 2025 for connecting a first repository was claude.com/code. This workflow is Claude Code on the web, the feature that has since been renamed cloud sessions.